One 500 kB research paper PDF takes about as many tokens as fifty average webpages: roughly 125,000 against roughly 2,500 for each 10 kB page. A large documentation page of 100 kB falls between them at around 25,000 tokens, equal to ten average pages or a fifth of the PDF. These approximate numbers describe typical token usage for content retrieved with the web fetch tool on the Claude API.